**Q: Claude Code mod: `$.agent.spawn` didn't throw, but no subagent started. How do I detect that?**

Check the resolved value for a `deny` field. When the Claude Code mods API refuses `$.agent.spawn`, the call resolves instead of rejecting, and no subagent starts. The result has the shape `{ deny: '<reason>' }`. If the user stopped a running turn, for example with Esc or **Stop**, it reads:

```javascript
{ deny: 'the session was stopped and nobody has sent input since' }
```

The spawn stays refused until the user's next input, and Claude Code won't repeat it for you, so save the arguments and call again from a `turn.complete` hook. This handling of `$.agent.spawn` after an interruption requires Claude Code v2.1.304 or later.